In-house counsel at a game studio keeps receiving screenshots from the community team showing fan shops and clone apps, each with the same question: should we do anything about this one? The infringement-triage skill of the IP Counsel Plugin (`ip-legal`), part of Anthropic's claude-for-legal repository, is built for that decision.

Given an apparent infringement, it decides among four responses: ignore it, send a soft letter, send a cease-and-desist letter (C&D), or file. Counsel runs it with the details of the case:

```
/ip-legal:infringement-triage [context]
```

The skill's defaults shift with the enforcement posture recorded during setup, which sits on an aggressive, measured or conservative spectrum. Like every output of the plugin, the result is a draft that a lawyer reviews, verifies and decides on.